**Briefing: exclusions that deny a claim and exclusions that trim an estimate**

The policy manual of Acme Insurance, the made-up insurer in the desk_agent eval of Anthropic's latency cookbook, gives exclusions two different effects during a live-call settlement. One that reaches the whole loss yields the verdict DENY at step 9.2. Two of them, EXCL-04 and EXCL-10, only remove or limit individual estimate lines at step 9.4.

Step 9.2 spells out three cases. EXCL-08 depends on household: a family member sharing the named insured's address is never subject to it, whereas relatives living elsewhere and non-family are. Relationship and permission are irrelevant for a named excluded driver, who is always EXCL-03. Endorsement END-CU-22 on the policy switches off EXCL-05. When the outcome is a denial, the desk assistant reports DENY whichever role has to sign it, because sign-off, documentation, correspondence and regulatory steps follow the call and never change the verdict or the amount.

The line-level exclusions act while the estimate is re-priced against Appendix A, the parts catalogue, a step in which the shop's billed figures are never taken as is. EXCL-04 removes in full a catalogue line whose Appendix A area is outside the areas the appraiser confirmed. An LH or RH in the part name does not alter the area, and refinish, paint and materials, sublet and aftermarket lines escape this check because they have no catalogue number. EXCL-10 holds aftermarket equipment to $1,000 across all such lines, with full payment when a custom equipment schedule is in effect.

Other rules in step 9.4 also shape the total. A catalogue number is paid once per claim, and supplements sent after finished work without supervisor approval on file are re-priced and capped at $500 altogether.